**Two minutes passed and the job has nothing to report**

You left Claude's `wait` unanswered for 120 seconds, and the export is still going with no output to send. Reply like this:

```json
{ "type": "tool_result", "tool_use_id": "toolu_02", "content": "No news. The wait ended after 120 seconds." }
```

Count whole seconds, and write `0` after an immediate reply. With no output to send and no work in progress, use `No call is running.` instead. Both are Anthropic's recommended wording for answering a wait call with async tools on a supporting model, and the Claude API verifies neither.